To free space in a Claude Code conversation that has several turns behind it, you can have the earlier turns summarized by running `/compact`; to start fresh instead, run `/clear`. These are the two choices after `/context` reports that the conversation has gone past a compaction window, such as the 200K boundary on 1M-context models. The message that prompts them is the compaction-window warning.